`client.beta.sessions.create` starts a Claude Managed Agents session from the Python SDK. Its `agent` argument references an agent that already exists, by ID and version, and `environment_id` references an environment created earlier. The `title` argument names the session, while `resources` attaches items such as a GitHub repository. This call also passes `async_tools={"type": "enabled"}`.

```python
session = client.beta.sessions.create(
    agent={"type": "agent", "id": agent.id, "version": agent.version},
    environment_id=environment.id,
    async_tools={"type": "enabled"},
    title="Code review session",
    resources=[...],
)
```